`choices[].message.content` and `choices[].message.role` give the reply from Claude and the role of its author, and Anthropic's OpenAI SDK compatibility layer fully supports both. The layer lets an official OpenAI SDK call the Claude API. In this Python example, `client` is an `OpenAI` client whose `base_url` is `https://api.anthropic.com/v1/`:

```python
response = client.chat.completions.create(
    model="claude-opus-5-6",
    messages=[{"role": "user", "content": "Who are you?"}],
)
print(response.choices[0].message.role)
print(response.choices[0].message.content)
```